# What a Claude Model Can Hold, Write and Already Knows

Three separate boundaries shape a request to a Claude model: how much it can take in, how much it can write, and how recent its built-in knowledge is.

## Taking in

Claude Fable 5, Fable 5.2, Opus 5.6, Sonnet 5.6 and Haiku 5.5 each have a context window of 1M tokens. Translating that number into words depends on the tokenizer. The current tokenizer arrived with Claude Opus 4.7, and under it 1M tokens is roughly 555k words, or 2.5M Unicode characters. Models before Opus 4.7 fit about 750k words into the same count, so a sizing rule carried over from them overestimates capacity.

## Writing out

Those same five models list a max output of 128K tokens. The figure describes the synchronous Messages API. The Message Batches API offers a higher ceiling of 300k output tokens as a beta, enabled with the `output-300k-2026-03-24` header, for these models:

- Opus: Claude Opus 5.5, 5, 4.8, 4.7 and 4.6
- Sonnet: Claude Sonnet 5.5, 5 and 4.6
- Haiku: Claude Haiku 5.5

Claude Fable 5 does not appear among them.

## Already knowing

The reliable knowledge cutoff is the date through which a model's knowledge is most extensive and reliable. Here the five models diverge. Claude Fable 5 stops earliest, at January 2026, which is also its training data cutoff. Claude Fable 5.2 and Haiku 5.5 reach June 2026, and Claude Opus 5.6 and Sonnet 5.6 reach October 2026.